# Troubleshooting Claude Code: four common surprises

## Claude does not see type errors after an edit

Seeing type errors and warnings after edits is a code intelligence capability in Claude Code, as are jumping to definitions and finding references. All three require code intelligence plugins, so check for those first when the capability is missing.

## Claude cannot reach a file outside the project

Access starts from the directory where you ran `claude`. Claude Code gets the files in that directory and in its subdirectories. Whether it can reach files elsewhere depends on your permission mode. Confirm which directory the session started in, then look at the permission mode in use.

The git state comes with the directory too. Claude Code can see the current branch, uncommitted changes and recent commit history.

## A saved preference seems to be absent in a new session

Auto memory holds the learnings that Claude saves automatically while you work, preferences among them. Two conditions govern what loads when a session starts:

- Auto memory has to be on.
- The load covers the first 200 lines or the first 25KB of MEMORY.md, whichever comes first.

A note on line 230 falls outside that startup load. So does a note on line 150, if the lines above it already add up to 25KB.

## Claude is heading in the wrong direction

You do not have to let the task finish. The user is part of Claude Code's agentic loop, the repeated cycle of gathering context, acting and verifying, and can interrupt it at any point. After interrupting, point Claude in a different direction, supply context that it lacked, or ask it to try another approach.